**Q: With all its review and monitoring, I assume Anthropic has solved the problem of wrong analytics answers that nobody notices?**

It hasn't, by its own account. Anthropic's data team said in June 2026 that it had no robust solution yet for the silent failure mode, where an answer from its Claude-based analytics agent is wrong but looks plausible and is used without objection. None of its online validation steps fully catches that case. The team named three mitigations. One is the provenance footer, which shows each response's source tier, data freshness and model owner. Another is explicit human sign-off on anything leadership-bound. The third is a standing eval for each domain's top KPIs that sanity-checks against the blessed dashboard daily.